Background commands started by the main conversation keep a non-interactive Claude Code run (`claude -p`) open. A dev server or a watch build is a typical example. The run waits until the command exits or reaches its time limit, and then Claude takes one more turn with the outcome. The default cap that stops background work 10 minutes after Claude's most recent turn doesn't end the wait while such a command is running.